A web designer moves between the Claude Code VS Code extension's chat panel and the desktop app's Code tab. She wants neither to keep snapshots of the files Claude edits, and she was about to set `fileCheckpointingEnabled` to `false`, as she once did for the terminal.

For these two surfaces, the switch is the environment variable `CLAUDE_CODE_DISABLE_FILE_CHECKPOINTING` instead of that key. She adds it to the `env` block of her user settings, `~/.claude/settings.json`, on the machine where the session runs:

```json
{
  "env": {
    "CLAUDE_CODE_DISABLE_FILE_CHECKPOINTING": "1"
  }
}
```

The variable also stops snapshots in the terminal, so `/rewind` has nothing to restore files from there either, and setting the key to `true` can't turn checkpointing back on.